Claude Console's Data retention page is where a customer-managed encryption key (CMEK) gets attached to a Claude Platform workspace. The attachment is permanent, with no removal or replacement afterward.

1. Select the workspace from the dropdown menu at the top of the page.
2. Under **Encryption key**, select the key and click **Save**.
3. Select the checkbox confirming that you have read the CMEK documentation, then click **Confirm**.

The Console then shows **Workspace settings updated.**